An office manager at a small architecture firm handles a steady flow of agreements that need signatures. She already works in Claude for much of her day and wants one place to prepare a document, get it out to the people who must sign, and see where it stands afterward.

DocuSeal, a plugin listed in the Claude marketplace, covers those three stages. Its listing summarizes it as "Sign, send & manage documents with DocuSeal" and says that it lets users create document templates, send them for signing and track submission status, all through Claude. For the office manager, the template is the reusable form of an agreement, sending puts it in front of signers, and submission status shows its progress. The listing page has an "Add to Claude" link for the plugin.